Before a board meeting, a consultant must show who is competing in one disease area. The directors want to see the field sorted by how far along each program is, and they also want totals.

According to its Claude marketplace listing, the Maven Bio connector enables competitive landscaping by indication, the condition that the drugs are meant to treat. The landscape can be grouped in three ways: by phase, by company or by mechanism. Grouping by phase answers the directors' first request, while the other two groupings arrange the same field by firm or by how the drugs work. For the totals, the listing names a separate capability: counts and aggregations across the entity graph, which is Maven Bio's set of linked records. The consultant makes both requests to Claude in plain language.